By default, a streamed Claude Messages API response buffers each key and value of a tool call's `input` until it is complete, and this can leave delays between events while the model generates a value. Tool use also supports fine-grained streaming of those parameter values. The option is switched on tool by tool, and its name is `eager_input_streaming`.